**`scan_invalid_archive` is a verdict on packaging only**

`scan_invalid_archive` appears as the `reason` of an `errored` content scan in the Plugins API when the scan refused a plugin version's archive or could not process it. The scan never checked what the files say, so the value is neither approval nor criticism of their content. Running the scan again does not help. Fix the archive by changing the files, then store a new version. With the `ce-plugins-2026-09-01` beta, the value is spelled `scan-invalid-archive`.